How does `quote-build` know whether an estimator has approved a geometry estimate in the claude-for-manufacturing plugin? It looks at the estimate's own `approval` fields and takes the state written there, since inferring approval from surrounding context is not how a consumer is meant to work. The estimate arrives from the skill as `draft` and changes only when the estimator rules at Gate 3. Anthropic's geometry estimate contract attributes this read-the-state behavior to rule 8 of the plugin's handoff contracts.